**Annotated terminal session: swapping releases under Docker Compose**

This session replaces a running release of self-hosted Claude Managed Agents with the one that ran before it. The swap is an outage. Clients are stopped beforehand, running sessions finish if they can, and workers that the operator started are shut down. When the target is 0.16.x or earlier, needed files are copied now as well, because sessions can lose them when that release starts. Docker Compose is the only platform where such files can be recovered.

Both `.env` files already contain `CMA_SANDBOX_WORKSPACE_KEEP=0`, which disables idle cleanup, the deletion of idle sessions' `/workspace` files. The operator wrote down the earlier value from the new `.env` and added the line where it was missing, since the default limit is 7 days.

```bash
unset ANTHROPIC_BASE_URL ANTHROPIC_API_KEY ANTHROPIC_AUTH_TOKEN
export COMPOSE_FILE=docker-compose.yml:docker-compose.egress.yml
unset CMA_SANDBOX_WORKSPACE_KEEP
```

Line 1 matters because Compose would pass those three values to the server, which uses them for model calls. Line 2 is for stacks with extra Compose files and must name all of them, including `docker-compose.yml` and any `docker-compose.override.yml`. A custom project name would be exported here as `COMPOSE_PROJECT_NAME`. Line 3 keeps a shell value from overriding the `0` in `.env`.

Next comes a pause, so that idle sandboxes save their memory store files. It lasts 1 minute longer than `CMA_SANDBOX_MAX_IDLE` in the new `.env`, or 2 minutes by default.

```bash
# new Compose directory
docker compose stop sandbox
docker compose down

# old Compose directory
docker compose up --build -d
```

The final command waits until the server is ready. If it fails, `docker compose logs` is the next command.